A freelancer building a classroom tool for a tutoring business opens her app and sees only an empty panel. She wants to know where to look first.

For a Zoom App that won't load or shows a blank panel, the Zoom plugin for Claude has an entry in its Zoom Apps SDK checklist, "Forum-Derived Top Questions (Zoom Apps)". According to that checklist, the most common causes are these three:

- The app's domain is not in the Marketplace allowlist.
- The app is being run in a normal browser, which needs preview/demo mode.
- Mixed content is blocked, or HTTPS is missing in the dev tunnel.

She can check each one in turn. First she confirms that her domain appears in the Marketplace allowlist. Then she checks whether she opened the app in an ordinary browser without preview/demo mode. Last, she looks for blocked mixed content and verifies that her dev tunnel uses HTTPS.